**`sandbox.enableWeakerNestedSandbox`**

`sandbox.enableWeakerNestedSandbox` is the Claude Code setting to look at when bubblewrap, a package that Bash sandboxing needs on Linux and WSL2, prints `Can't mount proc on /newroot/proc`. That error can appear when Claude Code runs inside an unprivileged container. The setting has a cost: it exposes process information that the sandbox around Claude's shell commands would otherwise hide.